Marta runs a bakery and reads her business summary between batches. She wants each item to be where she found it last time, and she wonders what happens when one of her tools returns nothing.

The business-pulse skill in Anthropic's Small Business plugin, published in the `anthropics/knowledge-work-plugins` GitHub repository, settles both points in a reference file named `output_template.md`. That file sets the exact structure that every Business Pulse report must follow, and it states, "Do not reorder sections." A section may be omitted only if its connector, meaning the linked tool that supplies its data, returned no data. The template also says never to leave an empty header. If the tool behind Marta's pipeline figures sends nothing back, the Pipeline heading is dropped entirely, and the remaining sections keep their order.